The container image for an ad-copy agent was built back when the agency paid for everything, so it still defines an API key in its environment. Now each advertiser is meant to pay, and the launch script adds that advertiser's token as a second variable. The engineer assumes the new variable wins.

It doesn't. Under Linked billing in Claude Platform OAuth (a Beta Service), a customer's OAuth access token bills only that customer, but it has to be the credential actually sent. When `ANTHROPIC_API_KEY` is present, the `ant` CLI sends the key instead, and so does an Anthropic SDK client that reads the token from `ANTHROPIC_AUTH_TOKEN`. Anthropic can then bill the agency rather than the advertiser. Unset the key wherever a customer's access token is used:

```bash
unset ANTHROPIC_API_KEY
export ANTHROPIC_AUTH_TOKEN="$CUSTOMER_ACCESS_TOKEN"
```